**Our planning tool has a page for each quarterly update, and I'd like a button that hands the work to Claude Cowork. What does the link look like?**

The link is `claude://cowork/new`. It opens a new Claude Cowork session in Claude Desktop on macOS, Windows, or Linux, and it is meant for "Open in Claude Cowork" buttons in your own tools. The optional `q` parameter prefills the composer, where the user writes the prompt:

```
claude://cowork/new?q=Draft%20the%20Q2%20update&folder=%2FUsers%2Fme%2Fdocs&file=%2FUsers%2Fme%2Fdocs%2Fnotes.md
```

This example prefills "Draft the Q2 update", attaches the folder `/Users/me/docs`, and attaches the file `/Users/me/docs/notes.md`. All values must be URL-encoded, and Claude Desktop asks the user to confirm the folder before it's used.